An extra layer of control can be placed on the sandbox where an agent's tool calls execute when the user runs that sandbox, which is the case in a self-hosted environment. A security boundary exists before any such layer is added, because the agent loop stays on Anthropic's servers, apart from the sandbox. That separation is set by Claude Managed Agents itself, and the added layer is what the NVIDIA OpenShell demo in the claude-quickstarts repository contributes.